Twenty replies into a thread about a checkout redesign, a product designer wants to see orders since the launch. The launch date and the affected regions were spelled out by a colleague near the top, and she starts copying those details into a long request so that nothing is missed.

The copying is unnecessary with Claude Tag. Claude reads the whole thread in which it is asked, so a request can point to something said earlier without describing it again. With the team's data warehouse connected, she can write in the thread: "@Claude chart daily orders since the launch date Marco mentioned, for the regions he listed." She still names the metric, and the earlier message supplies the period and the regions.